**What `vaults().archive(...)` expects as its argument**

`vaults().archive(...)` retires a vault in Claude Managed Agents (beta), and in the Anthropic Java SDK it is called with the vault's ID. A vault stores the credentials that sessions use to reach MCP servers. No params builder is involved in this call: the ID, which begins with `vlt_`, goes straight into the method. The object returned when the vault was created exposes that ID through `id()`.

```java
client.beta().vaults().archive(vault.id());
```